**We use most of a vendor's site but not its upload area. Surely a Claude Tag block on just that path is as solid as blocking the whole host?**

It isn't. Blocking only part of a host is less dependable than a full block, and it can break some tools. A block domain entry, the Bundle rule that refuses Claude's requests to the hosts it names, covers every port, method, and path by default; narrowing it trades that away.

Weigh both costs before you depend on a partial block. Even a whole-host block misses some routes, such as opening a page with Claude's fetch tool. Domain entries are managed through the Claude Tag API, which is in beta and available only to Claude Enterprise organizations.